**Three URL differences to look for, three to ignore**

Path, subdomain and non-default port are the differences that stop a vault credential from matching a declared MCP server in Claude Managed Agents (beta), leaving the agent's MCP calls unauthenticated. Capital letters in the host, an explicit default port or a final slash cause no trouble, since the platform lowercases scheme and host and strips default ports and trailing slashes from both URLs first. For an agent declaring `https://api.githubcopilot.com/mcp/`, dropping the last slash still matches, while dropping `/mcp` doesn't. The fields being compared are the credential's `mcp_server_url` and the agent's `mcp_servers[].url`.